**The matcher of an Agent SDK hook**

A matcher is an optional pattern attached to a hook (an event-driven callback function) in the Claude Agent SDK. The SDK tests the pattern against the event's target, such as the name of the tool involved. The pattern `"Write|Edit"` limits a hook to Write and Edit tool calls only. In TypeScript, where `protectEnvFiles` is your callback, it appears like this:

```typescript
hooks: {
  PreToolUse: [{ matcher: "Write|Edit", hooks: [protectEnvFiles] }]
}
```